Claude Code error reports contain error messages and stack traces from Claude Code's own internals. They go to a third-party error tracking service over TLS. Before anything leaves your machine, Claude Code redacts known patterns of secrets, file paths, email addresses, and other personal information. To opt out, set this environment variable:

```bash
export DISABLE_ERROR_REPORTING=1
```